Working from a locked-down build machine, a developer at a logistics firm tries to check his video calling setup against the vendor's online getting-started guide. The request never resolves, and he has to decide what to rely on in the meantime.

This case appears in the React Native Video SDK troubleshooting notes of the partner-built Zoom plugin, found in the anthropics/knowledge-work-plugins repository. The notes warn that direct remote verification of the quickstart can fail in environments with restricted DNS or network access. Their recommendation has two parts: prioritize the local package together with the crawled docs and reference as the baseline, and verify the quickstart when the network is available. The check is postponed, not dropped. He can continue with the installed package and crawled material now, then compare his setup with the quickstart once he has access.